A woman who has just started a small candle business knows one thing about how it should look: she likes a particular deep green. She has no idea which other shades would sit well beside it, and she needs a set of colors rather than a single one.

Color Palette Generator, a Claude plugin made by Pagespool and listed in the claude.com marketplace, is built for this. It produces up to eight colors that fit together. The starting point can be one color, like her green, or an idea, so someone with only a mood or theme in mind can begin from that instead. Eight is the upper limit on the palette's size. To get it, she opens the plugin's marketplace listing and chooses "Add to Claude".